**Is any role exempt from refused saves in Security Center?**

*Drafting help text for our attesters. If a save gets rejected over the comment, who do they escalate to for an override?*

Don't send them up the role ladder, because a higher role won't get the save accepted. The claude.ai Security posture page, headed **Security Center**, can refuse to save an attestation because of the comment attached to it, and role has no effect on those refusals.

A member with **Can manage**, a member whose custom role has **Owner access**, a **Primary owner**, and an **Owner** are all subject to them. Your help text should point attesters to the comment itself as the cause, and tell them that asking an Owner to save the same attestation doesn't bypass the refusal.